# How to Add a System Prompt to a Converse Call on Amazon Bedrock (Python)

These steps give Claude a role when you call it through the `converse` function on Amazon Bedrock. They assume that `client` is your Bedrock client, `model_id` identifies the Claude model you use, and `messages` holds the conversation.

**1. Write the role.** Describe who Claude should be and what the job covers:

```python
system_prompt = """
You are an AWS cloud support specialist. Your job is to answer user queries related 
to cloud hosting services on AWS.
"""
```

**2. Wrap it in the expected shape.** The `system` parameter expects a list of dictionaries, each with a `"text"` key, so the prompt becomes `[{"text": system_prompt}]`.

**3. Pass it at the top level of the call**, alongside `modelId` and `messages`:

```python
response = client.converse(
    modelId=model_id, 
    messages=messages, 
    system=[{"text": system_prompt}]
)
```

Because the system prompt is processed before any user message, Claude adopts the specialist role first and then reads the user's input.

**4. Check the effect.** Send "How do I host a Postgres database?" twice, once with the `system` argument and once without it. The call without it returns a broad answer spanning multiple cloud providers and self-hosting options. The call with the specialist prompt returns an answer limited to AWS solutions like RDS, Aurora and EC2-based deployments, includes AWS-specific setup steps, and names no competitors.